**I was told our Business Associate Agreement only covers Claude Code if we have zero data retention. Still true?**

That depends on your configuration. A Claude for Enterprise organization that has enabled HIPAA can bring local sessions under its Business Associate Agreement (BAA) without Zero Data Retention (ZDR). This works once the unified HIPAA configuration, or the earlier (local mode) configuration, has been applied, and it concerns local sessions in two places: the Claude Code CLI and the Code tab in Claude Desktop. What you heard still holds for any organization that lacks the HIPAA configuration, which needs ZDR for its BAA to cover Claude Code. Anthropic's HIPAA-ready offering Implementation Guide lists the Eligible Services.